# Translating Zoom Error Codes for End Users

A failed Zoom REST API call returns a JSON body with a numeric `code` and a `message`. The partner-built Zoom plugin, kept in the GitHub repository anthropics/knowledge-work-plugins, has a rest-api skill whose common-errors troubleshooting reference lists user-friendly error messages among its error-handling best practices. Its example is a small JavaScript function:

```javascript
function getUserFriendlyError(error) {
  const errorMap = {
    1001: 'User not found. Please check the email address.',
    300: 'Invalid request. Please check your input.',
    201: 'Your session has expired. Please sign in again.',
    4700: 'Permission denied. Please contact your administrator.',
    200: 'Too many requests. Please try again in a few moments.'
  };
  
  return errorMap[error.code] || 'An unexpected error occurred. Please try again.';
}
```

The function treats `error.code` as a key into the `errorMap` object. Five Zoom codes have entries, and each sentence tells the reader what to do next. For code 1001 the person is asked to check the email address, since the user was not found, and for code 300 the request is called invalid and the person is asked to check the input. Code 201 produces a notice that the session has expired and a prompt to sign in again. Code 4700 reports denied permission and points to an administrator. Code 200 says that too many requests were made and suggests trying again in a few moments.

Any code outside those five finds no entry in the map. The `||` operator then supplies the fallback, "An unexpected error occurred. Please try again." The keys are Zoom's own error codes from the response body rather than HTTP statuses, so 200 and 201 here do not mean the HTTP success responses `200 OK` and `201 Created`.